**Marking an MCP discovery answer as stale or fresh**

A Model Context Protocol (MCP) server on version 2026-07-28 that wants its `server/discover` answer treated as stale on arrival sends the value 0; a client then MAY request the result again whenever it is needed. A server content to have the answer reused sends a positive number instead, such as 3600000, and the client SHOULD regard the result as fresh for that number of milliseconds after receipt. Both signals go in the `ttlMs` field of `DiscoverResult`.